# Reading a log: the stream opened on a model that nobody requested

An engineer finds this record of a conversation that names `claude-fable-5` and sets `fallbacks` on every streamed request. It uses the server-side fallback beta (`server-side-fallback-2026-07-01`), offered on the Claude API and on Claude Models on Google Cloud (Anthropic managed).

| Turn | `message_start` names | `fallback` block | Entry for `claude-fable-5` in `usage.iterations` |
| --- | --- | --- | --- |
| 1 | `claude-fable-5` | Yes, partway through | Yes |
| 2 | `claude-opus-4-8` | No | No |
| 3 | `claude-fable-5` | No | Yes |

**Turn 1** is a refusal partway through the stream. Both attempts ran, so each counts against the rate limits of its own model, the declined one included.

**Turn 2** shows sticky routing. Once a fallback model has answered, follow-up requests in the conversation that set `fallbacks` can bypass the requested model. The route is chosen before the stream opens, which is why the first event already names `claude-opus-4-8`. The settings came from that model's entry in `fallbacks`. `claude-fable-5` didn't run and wasn't billed, and only the limits of `claude-opus-4-8` were used.

**Turn 3** isn't a defect. Sticky routing is best effort, and the requested model can be run again at any time, so the client has to cope with either model.

To make turn 2 possible, the API stores a hash of the start of the conversation plus the model's ID, and it doesn't store the content. Under zero data retention (ZDR) or with customer-managed encryption keys, nothing is recorded, so a row like turn 2 can't occur for those requests.